**"Hosted on Anthropic" or "hosted on Azure"?**

That question has to be answered before choosing a model for asynchronous summaries on one Claude platform. The Azure answer narrows the choice to Claude Haiku 5.5, Sonnet 5, Sonnet 5.5, Sonnet 5.6, Opus 4.8, Opus 5 and Opus 5.5. The Anthropic answer widens it to 17 models, identical to the Google Cloud (Google managed) selection. The platform with this two-way split is Microsoft Foundry, and the feature is background compaction, in beta under both hostings.